**One of our gateway's fallback routes forgets the user profile header. The requests still succeed, so what's the harm in the middle of a chat?**

For a `passthrough` user profile, the kind you create for a company that buys API access from you, the conversation can lose reasoning. When a conversation switches between a `passthrough` ID and any other ID, or no ID, the Claude API can drop the earlier thinking blocks, as it does with blocks from another account. Claude then answers without that earlier reasoning. The requests with no ID also aren't attributed to any end customer.

Send the same ID in `anthropic-user-profile-id` on every request in the conversation. Setting it in one shared place, such as the gateway or an API client wrapper, helps cover every route.